Developers with API accounts can now tell thinking tokens apart from the rest of their billed output, because Messages API responses report them separately. Anthropic announced this in its claude.com changelog, summarizing it as "Messages API responses now break thinking tokens out of the output tokens you are billed for." The changelog entry carries the title "See how many output tokens went to thinking."